A sales-enablement product has an agent that turns meeting notes into slide decks and spreadsheets. When the developer re-creates the agent on a self-hosted Claude Managed Agents server, using the definition that worked on the hosted service, the server refuses it.

The definition names prebuilt skills. The four prebuilt skills, `docx`, `pdf`, `pptx`, and `xlsx`, aren't available on a self-hosted server, and an agent that names any of them is refused.

The source of these skills is published at https://github.com/anthropics/skills. The developer takes the source for `pptx` and `xlsx`, uploads each one to the self-hosted server as a custom skill, and has the agent use those custom skills in place of the prebuilt names. The same steps apply if the product later needs `docx` or `pdf`.